The effort level, a setting in Claude's model menu, can be raised to improve an investment memo that draws on several financial data platforms. A higher level gives better synthesis when Claude combines data from those platforms and leads to higher-quality document outputs. Turning on thinking serves the same purpose, but only if the selected model has that toggle. Both adjustments are optional in the memo workflow, which uses capabilities available to Claude Enterprise customers.